**Autocomplete offers two similar choices**

A new hire on a language-learning app types `client.` in Anthropic's Python SDK, planning to upload lesson worksheets, and finds file methods in two places. The SDK offers the Files API in a stable namespace and a beta namespace, and each has its own job.

Ordinary work such as uploading, listing, downloading and deleting belongs in the stable one, `client.files`. The Files API is out of beta and needs no beta header, so the worksheets go there.

The beta namespace, `client.beta.files`, is for Files features that are themselves still in beta. Using one means calling this namespace and passing the feature's beta name, which Python takes in `betas`. One example is `scope_id`, which limits a file list to one session's files under a Managed Agents beta header.